**Giving every Claude Code user on a machine the same instructions**

An organization rolling out Claude Code across teams may want one set of instructions to follow developers into every repository. The choice of file depends on how far the instructions should reach. Advice tied to a single codebase goes into a project CLAUDE.md, the markdown instruction file committed with that repository. Instructions meant for all users on a machine, whatever repository they work in, go into the centrally managed CLAUDE.md. That file is skipped only when a developer launches a session with CLAUDE.md loading switched off entirely.